**A one-off removal from the terminal**

Kenji, a solo developer, stored a test token for his agent while prototyping. He wants to throw it away now, straight from his shell, without writing a program.

The Claude API's beta Delete a Credential endpoint removes a credential from its vault, and curl is enough to call it. Kenji sets `VAULT_ID` to the vault's identifier, `CREDENTIAL_ID` to the credential's identifier and `ANTHROPIC_API_KEY` to his API key, then runs:

```bash
curl https://api.anthropic.com/v1/vaults/$VAULT_ID/credentials/$CREDENTIAL_ID \
    -X DELETE \
    -H 'anthropic-version: 2026-10-21' \
    -H 'anthropic-beta: managed-agents-2026-04-01' \
    -H "Authorization: Bearer $ANTHROPIC_API_KEY"
```

The `-X DELETE` flag sets the method, and the key travels as a bearer token in the `Authorization` header. On success he sees a 200 reply whose `type` is `"vault_credential_deleted"`.